# A solar array's nightly graph sitting on disk

Every evening, a home solar monitor written in Rust saves a graph of the day's output as `chart.png`. Its owner wants Claude to comment on the dips, and was about to host the picture on a web server only to have a link to send.

No hosting is needed. The Anthropic Rust SDK (in beta) builds an image block directly from bytes. Read the file with `tokio::fs::read`, pass the bytes and the PNG media type to `ImageBlockParam::from_bytes`, and put the block in the user message's array:

```rust
let chart = tokio::fs::read("chart.png").await?;
let question = MessageParam::user([
    ImageBlockParam::from_bytes(chart, Base64ImageSourceMediaType::Png).into(),
    ContentBlockParam::text("When did output drop today?"),
]);
```

The media type is `Base64ImageSourceMediaType::Png` even though the program supplies plain bytes. The image block ends in `.into()`. The message is then passed to the request builder with `.messages([question])`.